# Questions about background sessions and fullscreen rendering in Claude Code

**I chose the classic renderer. Why is my attached session fullscreen?**

A background session that you open from agent view or with `claude attach` uses fullscreen rendering, the research preview renderer of the Claude Code CLI, every time. Your `tui` setting isn't consulted, and `CLAUDE_CODE_DISABLE_ALTERNATE_SCREEN` is disregarded as well.

**What is the reason for that?**

In a regular session, the classic renderer holds the conversation in the terminal's native scrollback, and that is why `Cmd+f` and tmux copy mode work with it as usual. Attaching is different: the terminal switches to the alternate screen buffer to show the background session. The classic renderer offers no scrollback and no mouse handling in that buffer.

**My Windows terminal leaves fragments behind in fullscreen. Do I need a workaround for background sessions?**

No. The fragments appear because fullscreen rendering sends just the changed cells from frame to frame, and some terminals, chiefly Windows Terminal and other ConPTY-backed hosts, coalesce those positioned writes wrongly. Bits of older output then linger until the window is resized. On Windows, Claude Code turns on full repaint by itself for background sessions and agent view.

**When do I set the variable on Windows, then?**

Only an interactive fullscreen session that you launch directly needs it. In PowerShell:

```powershell
$env:CLAUDE_CODE_ALT_SCREEN_FULL_REPAINT = "1"
claude
```